A conference-planning agent builds schedules for hundreds of speakers and can consult another model when it needs a second opinion. Its developer is raising the working model from Claude Fable 5.1 to Claude Fable 5.2 and hopes to leave the consulted model as it is.

On Claude Platform this arrangement is the advisor tool. The model carrying out the task is the executor, and the one it consults is the advisor, named in the advisor's `model` setting. With Claude Fable 5.2 as executor, just two values are allowed there: `claude-fable-5-2` (Claude Fable 5.2) or `claude-mythos-5-2` (Claude Mythos 5.2). The developer's setting still names `claude-fable-5-1`, so it has to change in the same migration.

Claude Mythos 5.2 is limited to organizations verified through Anthropic's verification programs, such as the Cyber Verification Program. Without that verification, the choice is `claude-fable-5-2`.